Assist is Assembled's support platform, powered by Claude. Its approach focuses on resolving complex Tier 2+ issues rather than just deflecting simple queries. Anthropic's guide "Building effective AI agents" reports that Assembled achieved a 20% increase in customer satisfaction while decreasing support spend, a reduction in escalations of over 50%, and an improvement of more than 30% in cases solved per hour.